Per-subdirectory test and lint commands are one of Anthropic's recommendations for using Claude Code in large codebases. Each subdirectory-level CLAUDE.md file should specify the commands that apply to that part of the code, because running the full suite after Claude changes one service causes timeouts and spends context on irrelevant output. Anthropic says the approach works well in service-oriented codebases, where each directory has its own test and build commands. Compiled-language monorepos with deep cross-directory dependencies are harder to scope this way and may require project-specific build configurations.